At a made-to-measure tailoring shop, two people split the work on a tool that turns fitting notes into order summaries. One handles access policies. The other asks what is left for her before the tool can send Claude anything.

The shop uses Claude Platform on AWS, where Anthropic runs the models and AWS supplies authentication and billing. Apart from IAM permissions, which her colleague is granting, a first API call has four prerequisites:

1. An active AWS account with a subscription to Claude Platform on AWS.
2. The AWS CLI, installed and configured.
3. Outbound web identity federation enabled on the account. It is disabled by default, and `aws iam enable-outbound-web-identity-federation` turns it on once per account.
4. The workspace ID, which starts with `wrkspc_` and appears under **Workspaces** in the Claude Console or on the AWS Console service page.